**`OTEL_LOGS_EXPORTER` in self-hosted Claude Managed Agents**

`OTEL_LOGS_EXPORTER` controls whether the self-hosted Claude Managed Agents server exports its log to an OpenTelemetry collector. With the variable set to `otlp`, the server sends its log lines to your collector in addition to writing them to standard error.

```
OTEL_LOGS_EXPORTER=otlp
```

The exported lines can identify people. Standard error remains the server's normal log output, and when the server runs under Docker, Kubernetes, or a service manager, that system collects the log from there.